"Session isn't responding" is the message Claude Code gives when you open a background session, the background service accepts the open, and then no output arrives for about ten seconds. Claude Code takes the silence to mean that the process relaying the session's terminal can't deliver output, so it ends the attempt rather than keep waiting. In agent view, where each background session has a row, the footer offers a restart:

```text
Press enter again to restart this session — it isn't responding (its conversation is saved and resumes).
```